**What changes for deployments at `ant` CLI 2.18.0**

`ant` CLI 2.18.0 is the version to update to when `ant apply` refuses a Claude API deployment because of `async_tools`. Some older versions read that field in the deployment response as an edit, even though nobody edited anything. From 2.18.0 on, a refusal still occurs for a deployment paused or unpaused since its last apply, including a server pause after a failed run. In that case, verify each time that no one else changed your resources, then pass `--force` for that apply only.